A procurement form asks Henrik where his e-learning quiz grader can run. The grader gives Claude a fixed reasoning allowance, and the buyer uses Microsoft's cloud.

That allowance is extended thinking (`budget_tokens` with thinking type `"enabled"`). It's listed as stable on Microsoft Foundry, the Claude API, Amazon Bedrock, Amazon Bedrock (`bedrock-runtime`), Claude Platform on AWS, and Claude Models on Google Cloud in both Anthropic managed and Google managed forms.

The supported model IDs are `claude-mythos-preview`, `claude-haiku-4-5-20251001`, `claude-opus-4-6`, `claude-sonnet-4-6`, and `claude-opus-4-5-20251101`.

Henrik can list those platforms on the form, with one caveat: extended thinking is deprecated even though the platform listing says stable. The migration path moves requests that set `budget_tokens` to adaptive thinking and effort, which Claude Opus 4.6 and Claude Sonnet 4.6 support.